Samuel heads marketing at a cloud backup company. His customers' ratings have slipped without explanation, a new plan is about to launch at an untested price, and his contact form yields names with little sense of who is serious.

The Perspective AI listing in the Claude marketplace names a typical use for each problem. Perspective AI runs research as conversations with an AI interviewer, and its connector lets Claude design and launch the studies. For the ratings, the listing names "NPS detractor and passive follow-up that explains the score." For the new plan, it names concept and pricing tests before launch. For the contact form, it names conversational intake that qualifies leads instead of collecting form fields. Samuel would describe each question to Claude, which can write the interview guide and set the structured fields to capture.